A "reset to defaults" button in a veterinary-clinic scheduling tool returns 400 every time. It edits the lab-results key used by a Claude Managed Agents session, and it clears the placement setting by sending an empty value:

```json
{ "injection_location": null }
```

On an `environment_variable` vault credential, `injection_location` holds `header` and `body`, the request parts where the real secret replaces the sandbox's placeholder. A create or update returns 400 in two cases. One is an explicit `null` for the object, for `header` or for `body`. The other is a request that would leave both locations disabled, since at least one must stay enabled.

Omit the object or field instead of sending `null`. On update, an omitted field keeps its current value, so a reset button should state what it wants, such as `{"header": true, "body": false}`. Merging also means `{"header": false}` fails on a header-only credential.